A Claude Code session launched with a `--tools` allowlist or a replaced system prompt cannot be copied into a background session, because the copy would not inherit those flags. Claude Code reports the limitation instead of producing an incomplete duplicate. A session that was dispatched from agent view (the `claude agents` screen for background sessions, currently in research preview) copies without this problem, and the new session starts with the same agent definition and the same appended instructions as its parent. The command subject to this rule is `/fork`.